The Pendo connector for Claude, a Claude marketplace listing that links Claude to Pendo's product analytics and behavioral data, offers three kinds of capability. First, it gives access to metadata about visitors and about accounts. Second, it lets users query user behavior. Third, it analyzes pages, features, and events. These are the capabilities named in the connector's description on the marketplace.